The CMEK documentation checkbox is a required confirmation that you have read about customer-managed encryption keys (CMEK), and its position depends on the Claude product. Claude Enterprise places it in the **Add key** dialog, to be selected before **Continue**. Claude Platform places it later, when you attach the AWS KMS key to a workspace: click **Save**, select the checkbox, then click **Confirm**. In each product it precedes the action that can't be undone.